**`401 Unauthorized` for a protected tool**

`401 Unauthorized`, with a `WWW-Authenticate` header carrying `resource_metadata`, is the answer a lazy-authentication MCP server (one that defers sign-in until Claude needs the user's account) should give when a protected tool is called without a token. This request tests it against a sample protected tool, `get_my_orders`:

```bash
curl -si http://localhost:3000/mcp \
  -H 'Content-Type: application/json' \
  -H 'Accept: application/json, text/event-stream' \
  -d '{"jsonrpc":"2.0","id":2,"method":"tools/call","params":{"name":"get_my_orders","arguments":{}}}'
```

A `200` with `isError: true` means the server is returning a tool error rather than failing the HTTP request.